Deciding where each Claude Office add-in setting belongs comes down to whether it differs between users. A value unique to each person, such as a gateway token, is routed to per-user config while the remaining values stay in the manifest; when no value differs, the manifest holds everything and the per-user step is skipped. Claude finds this out by asking specifically about gateway URLs and tokens, the Vertex project and region (some users may need another region for data residency), and shared versus team-specific Bedrock roles. This is Step 3 of the `claude-for-msft-365-install` setup wizard.